Material about Claude 3.5 models sits in two places, so a reader gathering it has two links to open. A PDF at https://www-cdn.anthropic.com/c7822cdc35ad788ec87e14b3a9d45010f1f86c38.pdf documents Claude Haiku 3.5 together with Claude Sonnet 3.5; its title is Claude Haiku 3.5 and Sonnet 3.5 System Card. The latest 3.5 addendum comes with the documentation of the Claude 3 models at https://www.anthropic.com/claude-3-model-card, which Anthropic titles the Claude 3 Model Card.